**The Compliance API setting on the Claude for Government tenant Config page**

**Compliance API** is a setting on the tenant Config page of Claude for Government that a tenant administrator can turn off. While it is off, nobody can create a key for the API in the organization admin portal or the tenant admin portal, and all calls to `/gateway-api/v1/compliance/activities` return a 400 error. Keys that worked before the change get the same error. Existing keys can still be listed and revoked in either portal, so an exposed key remains revocable.